`POST /v1/user_profiles/{id}/action_urls` creates a Verification Portal enrollment link, which an end customer uses to link their user profile to their Anthropic organization. The user profile's ID goes in the path, and the body sets `action.type` to `enroll_end_user`. Claude Platform on AWS uses a different endpoint, and Microsoft Foundry doesn't offer this one. In the Python SDK:

```python
client = anthropic.Anthropic()

action_url = client.user_profiles.action_urls.create(
    "uprof_011CZkZCu8hGbp5mYRQgUmz9",
    action={"type": "enroll_end_user"},
)

print(action_url.url)
```